When output from Anthropic's legal-clinic plugin carries the words "CHECK WITH [PROFESSOR] BEFORE SENDING", a trigger has fired, for instance a court filing, a deadline or a sensitive topic. The work does not enter any formal review queue, and the law student is the one who must loop in the professor. This behavior belongs to the configurable flags supervision style with informal review, one of three options a professor can select in `/legal-clinic:cold-start-interview`.